**Got my base64 string ready. Which field tells Claude that it's a PNG, and where does the string itself go?**

Both live in the image block's `source` object. For a base64 image sent to the Claude API, that object carries three fields. `source.type` is `"base64"`, which says that the image is embedded in the request. `source.media_type` declares the image format, such as `"image/png"`. `source.data` holds the encoded string.

In TypeScript, the block looks like this:

```typescript
import fs from "fs";

const imageData = fs.readFileSync("image.png").toString("base64");

// inside the content array of a user message
// { type: "image", source: { type: "base64", media_type: "image/png", data: imageData } }
```

Note the spelling `media_type`, with an underscore, and keep it inside `source` beside `data`. The finished block goes into the `content` array of a user message in `client.messages.create`.